**Our company pays for Claude Enterprise, so all our people get the Fable 5.2 launch offers, right?**

Not necessarily, because most Enterprise setups are excluded. On Enterprise, the extra Fable usage that marks the November 9, 2026 launch of Claude Fable 5.2 goes only to premium seats on legacy seat-based Enterprise plans. Standard seats on those legacy plans, self-serve Enterprise plans, and usage-based Enterprise plans get nothing from the offers. Fable limit resets, which restore usage spent on Fable models, also aren't available on HIPAA-ready Enterprise plans.

Outside Enterprise, the offers apply to Pro, Max, and Ultra plans and to both standard and premium seats on Team plans. The Free plan isn't eligible.